**Q: I'm new to Anthropic's Sandbox Runtime (srt) and want network rules that cover only part of a site. How do I write an entry, and how do wildcards work?**

An entry in lists such as `network.allowRead`, `allowWrite` or `denyWrite` is a host written as in `allowedDomains`, then an optional path using srt's filesystem globs, for example `git.example.com/admin`. The path is matched decoded, in any letter case and without the query.

The ask and deny lists match more broadly. There a host takes `*` anywhere (`*-upload.example.com`), and a `*` in the path matches `/` too, because a segment can hold `%2F`.

An entry covers what is under it. The exception is a glob in an allow list or in `unless` (an entry's list of exceptions), which matches exactly.